**Q: I'm new to MCP and planning a travel assistant. Do I need to cram flights, weather and email into one giant server?**

You don't. With the Model Context Protocol (MCP), one AI application can connect to several servers, and their specialized capabilities come together through a unified interface. A server is a program that exposes specific capabilities to AI applications, so each one can stick to its own domain.

A travel planner could connect three of them:

- A **Travel Server** for flights, hotels and itineraries
- A **Weather Server** for climate data and forecasts
- A **Calendar/Email Server** for schedules and communications

With all three connected, a single trip-planning task can search flights, check the forecast for the travel dates and add the trip to the user's calendar.